**Region control and fallback point to one backend**

A team running self-hosted Claude Managed Agents might want agents to choose their inference region, or want a second Claude model to respond after a safety classifier declines a request. Four of the five inference providers offer neither. On `bedrock`, `vertex`, `foundry`, and `gateway` (your own model gateway), including the `inference_geo` field gets the request refused, and a classifier decline closes the turn as a refusal. Both capabilities require setting `inference.provider` to `anthropic`, the Claude API.